`activity_name` is set to the `action` value when an Anthropic Compliance API `org_security_control_attestation_updated` activity maps to `activity_id` `99` (Other) in Open Cybersecurity Schema Framework (OCSF) 1.6.0. That case covers any `action` besides `attested`, `changed`, `renewed`, `cleared` and `lapsed`. Its `type_uid` is `300499`, the result of `class_uid * 100 + activity_id` with the Entity Management class, 3004.